Clients of a house-sitting app often type door codes and alarm PINs into the chat while explaining a visit. In testing on `claude-sonnet-5-5`, the developer found none of them in the assistant's saved notes and wonders whether that settles the matter.

It does not amount to a guarantee. With the Claude memory tool, which saves files under `/memories` across conversations, Claude usually refuses to write sensitive information to memory files, and "usually" leaves room for exceptions. The application performs every write, so it can enforce a firmer rule. For stronger guarantees, the developer adds validation that strips sensitive data before the handler writes the file. In practice, that means inspecting the text that Claude supplies, which is `file_text` for `create`, `new_str` for `str_replace` and `insert_text` for `insert`, and removing codes before anything reaches storage.